Staring at a new conversation, a property manager named Renard tries to phrase his request like a software specification, deletes it, and starts over. He wants a reusable helper for replying to tenant maintenance requests and assumes it takes technical language.

It doesn't. Renard is using **Create with Claude** in claude.ai or the Claude desktop app, where Claude assembles a plugin (a package of skills, commands, and connectors) from a description. He should tell Claude the job in the words he'd use with a colleague, covering three things: the task, when it comes up, and what a good result looks like. For example: "I reply to tenant repair requests. They arrive most mornings. A good reply is short, confirms the problem, and states the next step."